**Triage card: reading `invalid_grant` and 5xx after a linked customer approves again**

For support engineers whose product uses Linked billing (beta) on Claude Platform to bill Claude API requests to customers' organizations. The *code exchange* is the back-end call that redeems a customer's approval code. The *connection* is the link between the customer's organization and your user profile. Ask first which scopes the connection had and which the customer just approved.

**Case A: `invalid_grant`, with `billing:attribution offline_access` both before and now.**
- *Damage:* none. The connection remains as it was.
- *Action:* approving again will not produce new OAuth tokens here. If you need them, unlink the customer and have them link again.

**Case B: a 5xx response while the scopes were changing.**
- *Damage:* possible. The earlier connection might have ended before the failure, and requests billed to this customer are refused until a new exchange succeeds.
- *Action:* send the customer to approve again, asking for the new scopes.

**Case C: `invalid_grant` on the exchange that follows Case B.**
- *Damage:* the customer has still not been recovered, because no new exchange has succeeded.
- *Action:* take the second and last recovery step, which is to unlink the customer and have them link again.

Cases A and C show the same error and share a remedy, unlinking followed by a new link, but their urgency differs. In Case A the connection is intact and the relink is only a way to obtain tokens. In Case C it is how billing to the customer is restored. Either way, the new approval must come from a person with the Admin or Billing role in the customer's Claude organization.